**Q: Once my list is qualified and saved, does the Common Room prospect skill suggest anything to do with the best contacts?**

Yes. At the save step of List Mode, the Common Room prospect skill's procedure for qualifying a list the seller brings, Claude offers two follow-ups for the contacts rated Strong, the highest of the four fit ratings (Strong, Possible, Poor, Unknown). It can enroll those contacts or add them to a call list, and the skill points to contact-actions for that work. The instruction is to offer these actions when saving the approved rows.